**The call-list skill: purpose, triggers and arguments**

Anthropic's Small Business plugin, published in the GitHub repository anthropics/knowledge-work-plugins, includes a skill named `call-list`. Its job is to get a small business owner ready to make the day's calls. It runs another skill in the plugin, `lead-triage`, to rank the top five leads most worth calling. It then supplies talking points from email history, blocks time on the calendar and drafts follow-up messages.

Four phrases are listed as triggers: "call list," "who am I calling today," "top five to call today" and "block time for calls." One neighboring request goes elsewhere. An owner who wants leads scored or ranked, with no calendar blocks, is routed to `lead-triage` directly.

Two optional arguments adjust the run:

| Argument | Meaning | Default | Allowed form |
|---|---|---|---|
| `--n` | Number of leads to surface | `5` | 1–10 |
| `--date` | Date to build the call list for | today | `YYYY-MM-DD` |

With neither argument given, the skill builds a five-lead list for today.

Although the skill touches email, the calendar and HubSpot, three approval gates limit what it lets Claude do unprompted. Emails are never sent automatically, and drafts are presented for the owner's approval only. Calendar blocks are never created without the owner's confirmation, so the proposed list is shown first. HubSpot deal stages are never updated automatically.